**Q: Which fill-in fields work in every letter type for the Prior Authorization Review skill?**

Eleven placeholders are common to approval, denial and pend letters in the Prior Authorization Review skill from the anthropics/healthcare repository. A placeholder is a bracketed name in a letter template that the skill replaces automatically. The shared ones are:

- `[DATE]`
- `[PROVIDER_NAME]` and `[PROVIDER_NPI]`
- `[MEMBER_NAME]`, `[MEMBER_ID]` and `[DOB]`
- `[SERVICE_DESCRIPTION]`
- `[CPT_CODES]` and `[ICD10_CODES]`
- `[POLICY_ID]` and `[POLICY_TITLE]`

Together they cover the current date, the provider, the member, the requested service, the procedure and diagnosis codes, and the coverage policy. Each letter type also has placeholders of its own, such as `[AUTH_NUMBER]` for approvals.